A research assistant app has a "go deep" switch. The developer implements it by rewriting the top-level system prompt, which changes the cached prefix at the start of the conversation on every flip.

Mid-conversation system messages on the Claude API fit better, on models and platforms that support them. These are entries with role `system` inside the `messages` array. The orchestration-mode example (Python SDK, `claude-opus-5-6`) uses them to toggle a session-level mode for thorough, parallel subagent work. It appends the user's message first, then whichever notices are due:

```python
self.messages.append({"role": "user", "content": user_input})
self.messages.extend(self._due_system_messages())
```

The helper returns entries like `{"role": "system", "content": MODE_ENTER}`, where `MODE_ENTER` holds the full mode text. This order has two purposes. Every cached byte ahead of the system message stays untouched, and the placement rule is met: a mid-conversation system message follows a user turn.